`.claude/skills/` is the project location for custom Agent Skills in Claude Code, and `~/.claude/skills/` is its personal counterpart. A custom Skill is a directory containing a `SKILL.md` file, and placing it under one of these two paths makes it available with no API upload. The paths differ only by the leading `~/`:

```
~/.claude/skills/    personal Skills
.claude/skills/      project Skills
```